**Q: I already open the `ant` event stream before sending my message, so I figured I was safe. I still lose an event now and then. Shouldn't it print something when it's connected?**

It doesn't. `ant beta:sessions:events stream`, the Anthropic CLI's beta command for following a Claude Managed Agents session, prints nothing when the stream connects. Starting the command first therefore isn't quite enough: an event sent too soon afterward can still be missed, since the stream delivers only events emitted once it is open.

The interactive shell loop (`ant` 2.14.1 or later, with `jq`) handles this by pausing between opening and sending:

```sh
exec {stream}< <(ant beta:sessions:events stream --session-id "$SID" --format jsonl)
sleep 1
ant beta:sessions:events send --session-id "$SID" \
  --event '{type: user.message, content: [{type: text, text: "Summarize X"}]}'
```

That `sleep 1` gives the stream a moment to connect.